Franchise owners share one set of menu-update agents at a pizza chain, and head office wants each model-proxy token to carry the store number. The ordering app already writes `store_id` into each session's metadata, but the service that signs for tokens never sees it.

A self-hosted Claude Managed Agents server can pass it along. With `inference.provider: gateway` and `inference.credentials.supplier: oauth_exchange`, the server calls an assertion callback, an HTTP endpoint that returns a signed assertion. `inference.credentials.assertion.forward_metadata` (`CMA_INFERENCE__CREDENTIALS__ASSERTION__FORWARD_METADATA`) lists the session metadata keys whose values the server sends to that callback. It has no default. After the developer adds `store_id`, the value arrives under `session.metadata` in the callback's request body.

The value is whatever the API caller wrote, so a caller could name any store. The callback should check `store_id` against head office's own records before it signs anything.